# Worked example: who can read a request to Claude Tag

Sam types `@Claude` in a thread in the Slack channel `#gtm-west` and asks for the current state of a deal. Claude Tag, which is Claude working in a team's Slack channels, handles the task in a session bound to that thread and posts its answer back into the conversation. Several parties can read the exchange afterward, each by a different path.

**Sam's teammates in the channel.** All members of `#gtm-west` can open the thread and see both the request and the reply. A thread where Claude works is readable by everyone in its channel.

**An admin who is in the channel.** The admin reads the thread in Slack like everyone else. Admins are included among the channel members who can see Claude's threads.

**An admin browsing Claude Tag admin settings.** Sam's message does not appear there, because no admin page lists what individuals send Claude.

**The session record.** Anthropic retains a transcript for every Claude Tag session, this one included. If Sam later deletes the message, or the whole thread, in Slack, the content is not removed from that transcript.

**Sam's organization, through an API.** If the organization is on the Enterprise plan and has enabled the Compliance API, it can read the session's transcript through that API.

Sam's request is therefore readable in two ways even though it is absent from the admin pages: in the Slack thread by anyone in `#gtm-west`, and in the session transcript through the Compliance API when the Enterprise and enablement conditions are met.